**Q: Not every placeholder gets deleted under Anthropic's pitch-deck skill, right? I think "Click to add text" shapes stay.**

Yes, they stay. The pitch-deck skill in Anthropic's financial-services repository separates two kinds. Layout placeholders belong to the slide master or layout, use neutral colors matching the template theme and read "Click to add text"; the shape is kept and only its text is replaced. Instruction boxes are brightly colored (yellow, orange), carry guidance like "Insert X here" and use white or light text on a colored background; the entire shape is deleted and new content is created with production formatting. If it's unclear which kind a shape is, check whether it exists on an empty slide from the same template. Layout placeholders persist there, whereas instruction boxes are regular shapes.